A server process that restarts mid-conversation and rebuilds its prompt from a template may produce slightly different text than it sent an hour earlier. On Claude API models with preserved thinking, such as Claude Fable 5.2 or Sonnet 5.5, that difference is an edit, so earlier reasoning is dropped (`drop_block`) or the request fails (`error`). Prevention means loading the prompt from the conversation's own record instead of regenerating it. This practice is called freezing the rendered prompt: render `system` once, keep the bytes, and replay them through deploys, template changes and client upgrades.